**Hiding and stopping one plugin in Claude Desktop on 3P**

To take a single plugin out of view and stop it for people who installed it earlier, an administrator of Claude Desktop on 3P (third-party deployments) gives that plugin the value `not_available`. Leaving the plugin unlisted doesn't do this: anything that no name or `*` matches counts as available, unless the organization's own server marks it. The other possible values are `available`, `auto_install` and `required`. All four go in the `plugins` map of an `allowedPluginMarketplaces` entry set to `by_plugin`.

```json
{
  "installationPreference": "by_plugin",
  "plugins": { "Retired-Tool": "not_available" }
}
```